**The Agent tool (Claude Agent SDK)**

The Agent tool in the Claude Agent SDK lets an agent delegate specialized work to subagents. A subagent is another agent with its own instructions, its own tools and its own expertise. In Python, the main agent gains the tool when `"Agent"` is added to `allowed_tools` in `ClaudeAgentOptions`. The Claude Cookbook's chief of staff agent uses it to pass financial questions to a subagent called financial-analyst. Before claude-agent-sdk 0.2 the tool was named `Task`, and that name is still accepted.

```python
allowed_tools=["Agent"]
```